# Comparison: How the Escalation Question Changes by Practice Setting

The `/cold-start-interview` skill in the corporate-legal plugin of Anthropic's `anthropics/claude-for-legal` repository does not put the same escalation question to every lawyer. Escalation here means passing a matter to someone else for sign-off or a second opinion. The skill tells Claude to shape the question around the user's practice setting.

| Setting | What Claude asks about | Handling of the escalation chain |
|---|---|---|
| Solo / small firm, no hierarchy | When to bring in a colleague or outside counsel | Internal chain questions are skipped or reframed |
| Midsize / large firm | Approval chain, billing thresholds, who signs off above the user | Standard Part 1 question |
| In-house | Escalation matrix, who the GC/CLO is, when something goes to the business | Standard Part 1 question |
| Legal aid / clinic | Supervision structure, restrictions on practice | Supervision model: who supervises, and when a matter goes up to the supervising attorney |
| Government | Supervision structure, restrictions on practice | Adapted to the approval chain inside the agency or office |

Solo and small-firm users see a rewritten question. In place of "who approves above your authority," Claude asks "when do you bring in outside counsel for a second opinion." The `**Escalation:**` line in `## Company profile` is then written around consultation triggers, such as an outside counsel firm or a named senior colleague, and leaves internal approval levels out. The "deal lead" question in the M&A module is still asked of these users.

The setting also carries into the wording that every skill in the plugin uses when it recommends escalation: "loop in GC" for in-house counsel, "call outside counsel" for solo and small-firm lawyers, and "route to supervising attorney" for clinics.